Installing the `mcp` package is part of the start command for the sample server in the quickstart for MCP tunnels, a Claude Platform research preview:

```yaml
command: sh -c "pip install --quiet mcp && python hello_server.py"
```

That command runs in a `python:3.13-slim` container whose `working_dir` is `/app`. The Python script comes from the host, where `./hello_server.py` is mounted read-only at `/app/hello_server.py`. In the Docker Compose file, the service with these settings is called `hello-mcp`.